**Answering a question that needs math across many files**

Suppose a team holds a dozen CSV files, one per pump station, each with a full year of flow readings, and asks whether any station exceeded its design capacity and when that happened. Getting the answer means calculating across all twelve files, which is a job for code. The Messages API feature that fits is the code execution tool: Claude writes Python, runs it in an Anthropic-hosted container, and bases its reply on the printed output.